The common Classic scopes listed in the OAuth skill of the partner-built Zoom plugin cover meetings, users, recordings, webinars and Team Chat. Scopes without a level act on the user's own data, and those ending in `:admin` manage the account's data.

```
meeting:read               # View own meetings
meeting:write              # Create/edit own meetings
meeting:write:admin        # Manage all account meetings

user:read                  # View own profile
user:write:admin           # Manage account users

recording:read             # View own recordings
recording:write:admin      # Manage account recordings

webinar:read               # View own webinars
webinar:write:admin        # Manage account webinars

imchat:bot                 # Team Chat bot access
```